After moving a customer-support bot's workspace to the setup where the company supplies its own storage, a telecom developer drafts the on-call rota. She leaves out any duty for flagged conversations, expecting Anthropic's staff to keep handling them as before.

The rota needs that duty. The setup is Enterprise Frontier Safeguards (EFS) on Claude Platform, and workspaces that use EFS always have Anthropic Human Review off. Anthropic Human Review is the process in which a small team of approved Anthropic reviewers looks at what automated safety monitoring finds.

Automated monitoring still checks prompts and responses for misuse in an EFS workspace. The difference is who follows up: the organization's own team gets a Safety Case to review instead of Anthropic's team. Anthropic's guidance on reviewing Safety Cases should be read before Anthropic Human Review is turned off.